The `/create-docker-mcp-tunnel` command, part of the mcp-tunnels plugin in anthropics/claude-plugins-official, leaves registration of the certificate authority (CA) to the user, who does it in the Claude Console. On the tunnel detail page, the user scrolls to **Certificates**, chooses **Add certificate**, and uploads `data/ca.crt` from the deployment directory. Pasting the file's contents also works, and the command can print them for copying:

```bash
cat data/ca.crt
```

Once a certificate is registered, the Anthropic MCP tunnel's status flips to **Active**. Before that point the tunnel is absent from the agent picker.